1024 tokens is the smallest thinking budget that Claude models older than the 4.6 generation accept, and the budget must also be strictly lower than `maxTokens`. A budget equal to `maxTokens` therefore breaks the rule. Those older models turn thinking on by way of such a fixed budget. In the Claude API Java SDK the number goes to `budgetTokens` on a `ThinkingConfigEnabled` builder, shown here at the minimum:

```java
.maxTokens(2000L)
.thinking(ThinkingConfigEnabled.builder().budgetTokens(1024).build())
```